**Our Claude usage report shows `null` for model and workspace in every row. How do I break the totals down?**

Those fields stay `null` until you group by them. The Claude API's legacy `GET /v1/organizations/usage_report/messages` endpoint takes a `group_by[]` query parameter with any subset of `account_id`, `api_key_id`, `context_window`, `inference_geo`, `model`, `service_account_id`, `service_tier`, `speed` and `workspace_id`. Once you group, a time bucket's `results` list may hold several items, and any of these fields you did not group by remains `null`.

```bash
curl -G https://api.anthropic.com/v1/organizations/usage_report/messages \
    -H 'anthropic-version: 2026-10-21' \
    -H "Authorization: Bearer $ANTHROPIC_API_KEY" \
    -d 'starting_at=2025-08-01T00:00:00Z' \
    -d 'group_by[]=model' \
    -d 'group_by[]=workspace_id'
```

New integrations should use `GET /v1/organizations/analytics/usage` instead.